The company newsletter guide in the internal-comms skill of Anthropic's anthropics/skills repository ends with an example format made of four sections. Each heading begins with an emoji code:

```
:megaphone: Company Announcements
:dart: Progress on Priorities
:pillar: Leadership Updates
:thread: Social Updates
```

Bullets follow each heading, and "Progress on Priorities" is organized as areas that have sub-area bullets nested beneath them.